**How the Quality Register page treats each status**

Every row in the claude-for-manufacturing plugin's quality register (repository anthropics/claude-plugins-official) stands for one NCR and has a required `status` field, written by the skills `ncr-writeup` and `root-cause-capa`. The field takes four values: `blocked`, `awaiting_approval`, `open` and `closed`. The quality register record contract spells out what the Quality Register page does with the three values other than `open`.

| `status` | Meaning | Where the page puts it | What the row shows |
|---|---|---|---|
| `awaiting_approval` | The NCR is not yet `approved` | Counted in *awaiting approval*, not in *open* | The draft state |
| `blocked` | No locatable requirement | Listed with the open items | The pill *blocked* and the reason "no locatable requirement" |
| `closed` | The user said to close it | Out of every open count, in the collapsed closed section | Its `closed_at` timestamp |

The two unfinished states are handled differently. An unapproved NCR is tallied separately and stays out of the *open* number. A blocked NCR, whose `requirement_cited` field is null because the requirement could not be located, sits alongside the open items and is marked by its pill and reason. A closed row contributes to no open count at all.

Timeliness is counted with similar care. `due_date` holds the next committed date: the escape clock (the NCR's notification deadline), then a customer-stated due date for the 8D investigation. A row with a null `due_date` reads *no due date*, and the page counts it neither as overdue nor as on time.